For every attendee to see one matching custom layout in a Zoom meeting, the drawing calls are made on the host's side and again on each participant's side. Participants call `runRenderingContext()` as the host does, call `drawParticipant()` per participant at the host's positions, and call `drawImage()` with the host's background. The layout itself starts in the host's UI panel and reaches participants through Socket.io or a backend. This Zoom Layers API design is the architecture given in the Immersive Experiences guide of the Zoom plugin for Claude.